Priya, a platform engineer, is adding automatic checks to her team's Claude Code plugin and has an empty file in front of her. She wants to know what the outermost level of that file looks like before she writes any scripts.

The plugin-structure skill, part of the plugin-dev plugin in Anthropic's claude-plugins-official repository, answers with its advanced example, a made-up plugin called `enterprise-devops`. Its `hooks/hooks.json` uses hook event names as top-level keys: `PreToolUse`, `PostToolUse`, `Stop` and `SessionStart`. Every event holds an array of entries. An entry pairs a `matcher`, the pattern it applies to, with a `hooks` array listing the actions. One event, taken from the example:

```json
{
  "SessionStart": [
    {
      "matcher": ".*",
      "hooks": [
        {
          "type": "command",
          "command": "bash ${CLAUDE_PLUGIN_ROOT}/hooks/scripts/security/validate-permissions.sh",
          "timeout": 20
        }
      ]
    }
  ]
}
```